With **Allow local MCP servers** turned off in the Enterprise Admin Console, two kinds of server need to be listed in Claude Code for a signed-in developer: a server in `managed-mcp.json` that has `${VAR}` in its command or arguments, and a local server from a plugin enabled by the managed settings. Both use `allowedMcpServers`, taken from the console's JSON if it has that list and from the computer otherwise. For the plugin's server to start, its entry must be a `serverCommand` entry.